# Reading a hillclimb report someone else generated

A teammate hands you a `report.html` from a hillclimb eval run. Each visible element traces back to a field in `state.json` (hillclimb schema v2), and knowing the mapping tells you what you are looking at.

**The grey header bar** comes from the optional `source` object, which records provenance. It carries the data directory's relative path in `path`, a file count in `n_files`, an ISO 8601 timestamp in `generated_at`, and `content_sha`, a sha256 taken over the sorted (relpath, file-sha) pairs.

**The executive summary** is stored in `summary.narrative`. A model writes this markdown and rewrites it after every round, so a report built partway through a run holds a running account; the finalized version is a 4-part summary. A sibling field, `summary.best_variant`, gives the id of the best variant, for example `v1`.

**The score-by-split chart** draws on `summary.test`, `summary.val` and `summary.train`, each an optional `SplitScore`. Treat `test` as the headline number: it is shown with confidence interval (CI) bars. The chart takes its title from `summary.headline_metric`, the id of the metric over which those split scores were computed. If the run graded several metrics, that field tells you which one the chart reflects.

**Elements you can't find** usually correspond to fields that were left out. Anything not marked required is optional, and the renderer hides what is absent. A report with no header bar is consistent with a state lacking `source`, and a state limited to `metrics`, `variants` and `examples` still renders properly. Richer states add reps, splits, judge explanations, attachments and CIs to the page.